**Pre-merge checklist: Claude API prompt caching in a TypeScript agent**

Use this list when a pull request touches code that builds `tools`, `system` or `messages`. The Claude API renders them in that order and caches the prefix, meaning the exact bytes up to each `cache_control` breakpoint. A changed byte invalidates everything after it.

1. **Search for clocks and random IDs.** `Date.now()` in the system prompt changes the prefix on every request. `crypto.randomUUID()` or a request ID early in the content makes each request unique. The Python counterparts are `datetime.now()`, `time.time()` and `uuid4()`. None of them raises an error.

   ```typescript
   // Reject: a new prefix on every call
   const system = `Trace ${crypto.randomUUID()} at ${Date.now()}\n${AGENT_RULES}`;
   ```

2. **Confirm that all users get the same tools.** Tools occupy position 0 of the prompt. A helper that assembles a different set per user, in the style of Python's `tools=build_tools(user)`, leaves nothing to cache across users, however stable the system prompt is.

3. **Choose a remedy for each finding.** There are three: move the dynamic value after the last breakpoint, make it deterministic, or delete it if it isn't load-bearing. A trace ID that only the logs use can be deleted from the prompt. A time that Claude needs can go after the final breakpoint.

4. **Count the breakpoints.** One request allows 4 at most. Include markers added by every module that contributes to the request.

5. **Check where the markers sit.** `cache_control` goes on any content block: a tool definition, a system text block, or a message block of type `text`, `image`, `tool_use`, `tool_result` or `document`. An agent can therefore mark a `tool_result` block as readily as its system prompt.

   ```typescript
   const systemBlocks = [
     { type: "text", text: AGENT_RULES, cache_control: { type: "ephemeral" } },
   ];
   ```